Whether the Claude API or the application discards thinking blocks invalidated by pruned computer use screenshots depends on `thinking.type`. With `"disabled"` or `"between_tools"`, on a model that accepts that value, the application itself deletes all `thinking` and `redacted_thinking` blocks following the earliest removed screenshot. With `"adaptive"`, on a model with preserved thinking, the API can do it. Starting at the first pruned request and on each one afterward, include the beta header `thinking-binding-controls-2026-08-01` and set `thinking.block_binding.prefix_mismatch_behavior` to `"drop_block"`:

```json
"thinking": {
  "type": "adaptive",
  "block_binding": {
    "prefix_mismatch_behavior": "drop_block"
  }
}
```